`BetaServiceAccountTarget` is a beta object in the Claude API that is used with federation rules, the workload identity federation rules managed under `/v1/organizations/federation_rules`. Its function is stated in one line: "Bind to a fixed service account by ID." It is separate from `BetaFederationRuleMatch`, the object that decides whether an incoming JWT (JSON Web Token) qualifies for a rule.